**Where credentials go in Anthropic's email demo**

Before the Email Agent Demo (Anthropic's Claude Code SDK sample email client) is run, it needs an Anthropic API key and the credentials of an email account. Both are kept as plain text environment variables, which is one reason to run the application only on your own machine. The place to enter them is a file named `.env`, made from the template `.env.example` with this command:

```bash
cp .env.example .env
```